**The reminder that is added for one request and gone in the next**

Temporary nudges are often spliced into a request and dropped afterwards. Models with preserved thinking on the Claude API (Claude Haiku 5.5 and Claude Mythos 5.2, for instance) treat the drop as a rewrite of the conversation, and the reasoning after it is lost or the request fails. Leaving the nudge in place permanently and letting the API clear it avoids this. Sonnet 5.5 should not get one after each tool result, whatever the form. The mechanism is the turn-scoped system message, beta `mid-conversation-system-clear-at-2026-08-21`, appended in Python after the `tool_result` message:

```python
messages.append({"role": "system", "clear_at": "next_user_message", "content": "Stay within the budget."})
```